**Is a session budget in Claude Managed Agents a hard ceiling when workflow runs are active? I'd always treated it as exact.**

Spending can go somewhat past it. With dynamic workflows (beta), a workflow run executes an agent-written program whose agents work in separate session threads. When the session reaches its budget, every open run pauses, but each thread first completes the model request it had already started. A run can therefore pass the budget by one request per working thread: with 20 threads working, up to 20 requests.

The session then reports `idle` with `budget_reached`. If a tool call is also waiting, it reports `requires_action` instead, so a client that watches only for `budget_reached` can miss the pause.